If a request needs an entirely wrong process, falls outside the plant's size envelope or requires a certification the plant lacks, the automated steps halt with a no-bid recommendation and a specific reason, and this happens before any questions for the customer are written. The estimator keeps the power to override and carry on, since the halt applies to the sequence and leaves the inquiry open, with nothing cancelled or closed. The Claude for Manufacturing `customer-inquiry-intake` skill calls this behavior the hard-disqualifier stop.